Administrators may need to cap usage per user, keep an allowlist of Model Context Protocol (MCP) servers, toggle features, scan skills, or distribute skills, hooks and plugins. They may also want to configure an endpoint or gateway, set data retention policies, manage users through a UI with role-based access control (RBAC), or offer ready-made projects and incognito chats. These controls, along with auto-updates, a status line, an organization announcement and the admin console, exist in Claude Desktop on third-party (3P), the deployment mode that uses an organization-configured inference provider.